In a freight-quote chatbot's logs, one shipper's renewal shows a `500`, then an immediate resend that got `429`, then a frozen account. The developer expected the `429` to mean "wait and try later." On a first request it does. Anthropic's Python refresh sample for Linked billing (Claude Platform OAuth, beta) is stricter with the resend that follows a lost refresh, because the first send might have used up the token:

```python
try:
    response = httpx2.post(TOKEN_URL, json=request, timeout=REQUEST_TIMEOUT)
except httpx2.TransportError:
    raise hold_error(connection_id, "Two refreshes got no answer.") from None
if response.status_code != 200:
    raise hold_error(connection_id, "The second refresh failed.")
```

`hold_error` builds the `RefreshOnHoldError` that forbids another send. Only `200` passes. A `429`, a `503` refusal, `invalid_grant`, any other status, and any transport error, even a connect failure, all raise it. The stored `hold_reason` remains `"lost"` in each case.